**Q: I'm a new PM and just found write-spec in the product-management plugin. When am I actually supposed to reach for it?**

The write-spec skill, part of the product-management plugin in the anthropics/knowledge-work-plugins repository, names four situations in its description. The first is turning a vague idea or a user request into a structured document. The second is scoping a feature with goals and non-goals, meaning what the feature should achieve and what it explicitly will not do. The third is defining success metrics and acceptance criteria. The fourth is breaking a big ask into a phased spec. In each case the output is a feature spec or a product requirements document (PRD).